**Account-level settings for Zoom Rooms**

For an app that works with Zoom Room account settings, two base granular OAuth scopes apply: `zoom_rooms:read:account_settings` to fetch them and `zoom_rooms:update:account_settings` to change them. A final segment, `:admin` or `:master`, sets the level, and each base scope is listed with both.

```text
zoom_rooms:read:account_settings:master     Get Zoom Room account settings
zoom_rooms:update:account_settings:admin    Update Zoom Room account settings
```

This mapping is given by `granular-scopes.md` in its Zoom Rooms Account table. The file belongs to the OAuth skill of the partner-built Zoom plugin in Anthropic's knowledge-work-plugins repository.